Revocation comes last when a Claude Enterprise MCP tunnel recovers from a lost certificate authority (CA). Before the old CA and the setup token are revoked, the new CA has to pass a fingerprint comparison and a tool call test, and before those checks the install has to serve the new certificate. This serve, check, revoke sequence is the procedure for switching to a CA that setup added. It covers research preview tunnels from release 3.0.0 onward.